A monitoring engineer is wiring a new service into the company's alerting and would like an AI agent to help set up where alerts come from, how they are grouped and where they go. The company runs its incidents in Rootly. The Rootly MCP server, a connector in the Claude marketplace that gives MCP clients access to Rootly, lists eight alert tools for this kind of work:

- attach_alert
- create_alert
- create_alert_event
- create_alert_group
- create_alert_route
- create_alert_routing_rule
- create_alert_urgency
- create_alerts_source

Going by their names, create_alerts_source covers where alerts originate, create_alert_group covers grouping, and create_alert_route with create_alert_routing_rule covers routing. The server works through the Rootly API, so the alerts an agent manages are the ones in her Rootly platform.